Duplicate Claude Managed Agents resources after a second `ant apply` are what happens when the file holding the earlier IDs is gone. That file belongs next to the agent and environment definitions and gets committed with them. The application should not depend on it at run time, though. An agent ID, found at `resources["./agents/<name>.md"].id` under the path shown in the plan, is copied a single time into env vars or app config, as are the environment ID and any scheduled deployment's ID. The file in question is `claude-lock.json`.